Your Anthropic organization ID goes on the key you use for customer-managed encryption keys (CMEK), tying that key to your organization. Where it goes depends on the key management service (KMS): a key policy condition, a label, or a tag. A key that lacks the ID fails Anthropic's check when you click **Verify**, or **Add** on Claude Enterprise. Claude Platform on AWS is the exception, because its key policy names your AWS account in place of the organization ID.